**Short-answer exercise with model solutions: Claude Enterprise and the Admin API**

The three problems concern a Claude Enterprise (claude.ai) organization that calls the Admin API with an Enterprise Admin API key.

**Problem 1.** A script must print the custom roles attached to a group called Design, then detach one of them. How much of this can the API do?

*Solution.* Only the first half. Reading groups with `GET /v1/organizations/rbac_groups`, or one group with `GET /v1/organizations/rbac_groups/{rbac_group_id}`, shows the custom roles attached. Detaching a role is not possible through the API. An administrator changes attachments in claude.ai organization settings (https://claude.ai/admin-settings).

**Problem 2.** A key holds `read:members` and nothing else. Can it perform the read in problem 1? Name two scopes that can.

*Solution.* It cannot. `read:members` serves member and invite `GET` endpoints, and the custom-role endpoints accept it, but group reads call for `read:rbac_groups`. The other option is `read:org_audit`, a read-only scope valid for every `GET` endpoint in user management, from members and invites through groups, group members and custom roles.

**Problem 3.** A sister company runs a Claude Console (Claude Platform) organization and wants to reuse your scripts for spend limits, plugins, project tags, Claude Tag and Claude Academy enrollments. Which ones will work there, and which caveats apply to your own organization?

*Solution.* None will work, since all five sets of endpoints are limited to Claude Enterprise. Within Claude Enterprise, project tags and Claude Tag are in beta. Claude Academy enrollment endpoints carry an extra exception: organizations with HIPAA readiness enabled do not have them.